**Can an admin view a Claude Tag credential after saving it?**

No. An admin who saved a credential for Claude's work in Slack and later returns to read its value will not see it, since a saved credential is never shown a second time. The screens accept a credential without offering a way to display it afterward. Claude Tag describes this property by calling its credential setup screens write-only.